To get an answer about a PDF that users can verify against the file, send the Claude API one user message holding two items: the PDF first, the question second. The PDF item states its media type, holds the base64 string (`pdf_data` below) and has a title that comes back with each reference. The setting that switches the references on is the document block's `citations` field, set to `{"enabled": True}`. Every current Claude model supports it, including `claude-sonnet-5-5`, shown here with `client` as an Anthropic Python SDK client.

```python
document = {
    "type": "document",
    "source": {"type": "base64", "media_type": "application/pdf", "data": pdf_data},
    "title": "Amazon 2023 Shareholder Letter",
    "citations": {"enabled": True},
}
question = {"type": "text", "text": "What was Amazon's total revenue in 2023?"}

response = client.messages.create(
    model="claude-sonnet-5-5",
    max_tokens=2048,
    messages=[{"role": "user", "content": [document, question]}],
)
```